The owner of a small design studio has an idea for an internal tool but can't carry out half of the steps, so she keeps shelving it. Larisa Cavallaro, AI Automation Engineer at Zapier, spoke to this gap in Anthropic's Q&A on Claude Cowork. She said the barrier between "having an idea" and "shipping something" had collapsed. In her view, the skill that matters now isn't knowing how to do every step; it is knowing clearly what you're trying to accomplish and being able to direct toward that outcome. She kept a qualification attached: "Execution is still real work, but the ceiling on what one person can ship has moved dramatically." By Cavallaro's reasoning, the owner's starting point is a clear statement of the outcome she wants.